**Q: I've just been handed our Slack admin duties. What's the first step to move the workspace from the earlier Claude in Slack to Claude Tag, and must I flip every channel by hand?**

Start by opening `claude.ai/admin-settings/claude-tag` and checking whether the workspace is paired, meaning connected to your Claude organization. If it isn't paired, run setup. If it is, the workspace is already on Claude Tag.

No per-channel action is needed. After pairing, channels and the DMs of users who linked their claude.ai accounts answer with the New version (Claude Tag) by default. It's still worth a quick check under **Claude's access > Channels** for anything left on Legacy, the earlier app. The New version also starts with no access of its own, so plan to add its connections next.